**Q: My understanding is that looking someone up in Prospector is read-only and won't drop a new contact into our Common Room workspace. Can you confirm?**

Correct: the Common Room contact-research skill states that reading Prospector adds nothing to the workspace. The skill uses Prospector for people who aren't in Common Room. It searches `ProspectorContact` with `fullName` `like` the name and `companyDomain` `eq` the company's domain, and requests `title`, `companyName`, `seniority` and `linkedInHandle`. When several people match, Claude is told to show them and ask which one you mean. When nobody matches, it says so and offers a web search on the person's name and company.